`cache_control` blocks, the markers used for prompt caching on the Claude API, are allowed in a token counting request but trigger no caching there. The `messages/count_tokens` endpoint produces its estimate without any caching logic. Prompt caching, which lowers cost and latency on repeated prompts by caching prompt prefixes, takes place only when a message is actually created.